Finding the tasks one owns or has been assigned in Evernote, narrowed by priority, is possible from a connected AI tool. So is creating a task, changing its status or updating its due date. These tasks live inside notes, and the feature is headed "Manage tasks inside your notes" in the Claude marketplace listing for the Evernote plugin, where it is one of the key features of the Evernote MCP server.